# Design note: retries in a Claude Enterprise sign-out job

An incident-response job calls the beta Admin API endpoint `POST /v1/organizations/users/{user_id}/sign_out` for Claude Enterprise members, using a `write:members` key and the header `anthropic-beta: admin-user-sign-out-2026-10-08`. These are its retry rules.

**Repeats need no guard.** Sending the request twice is safe. With nothing left to end, it still answers 200. If the person has picked up a session, trusted device, or OAuth token since the first call, the second call ends it.

**On 503, resend.** This status means that a service the request depends on is temporarily unavailable. Nothing that was already ended comes back, and the next attempt handles the remainder.

**On 429, wait for `retry-after`.** Sign-out has no separate limit and falls under the one shared across Admin API endpoints. The job follows the header's timing.

**After 200, consider a second pass.** A sign-in that had already begun may complete while the request runs or within the 5 minutes that follow. The job resends when the audit log export or the Compliance API's Activity Feed records a later sign-in. Because neither records sign-ins to apps such as Claude Code, the job also resends after 5 minutes whenever the person was signing in to such an app.

**Report 200 narrowly.** The status doesn't confirm two steps: clearing the record of browsers where the person skipped two-step verification, which makes them face the second step again, and removing push-notification registrations for phones, desktop apps, and browsers. The push removal runs asynchronously, typically within a minute and rarely longer. The job's report lists both as unconfirmed.